**Questions and Answers: Markets and Forecasts in the Polywhaler Plugin for Claude**

*How does the plugin rank events?*
Polywhaler offers two orderings. One is by whale volume, where "whale" refers to the large trades it tracks on Polymarket and Kalshi. The other is by an event's buys with high trade scores. A trade score is Polywhaler's 0 to 100 reading of one Polymarket buy, and a high one is not evidence of insider trading.

*Does it cover positions that were not placed as one large trade?*
Yes. The market data includes positions built from many smaller fills.

*What else belongs to the market data?*
Claude can read about Polymarket's crypto price markets, consult the Black Swan tail-risk radar, and retrieve the daily briefings of The Prophet.

*Whose Bitcoin forecast is it, and how often is it made?*
The forecast is Polywhaler's, and it is hourly. Polywhaler fits it to price markets on both Polymarket and Kalshi. The plugin also provides the source markets behind the forecast and its history.

*Which tools handle markets and general information?*
They include `list_markets`, `list_crypto_markets`, `list_outcomes`, `list_insider_events`, `list_oracle_editions`, `get_black_swan_status`, `get_active_methodology` and `get_usage`.

*Can Claude place a trade through the plugin after reading a forecast?*
No. None of the Polywhaler tools can place an order, move money or access a trading account. All of them are read only, apart from the watchlist of wallets that the user follows.